Repeat buyers at a denim brand tell the chat widget their inseam on every visit, and the widget answers exchange questions from a pasted FAQ that went stale last spring.

Both complaints map onto the shopping agent in Claude for commerce, an open-source blueprint for commerce agents on Claude. For customer care, the agent answers questions about orders, delivery, returns, and policies from the business's own order and policy systems. The developer exposes those systems by implementing the agent's single backend interface, which also spans catalog, cart, preferences, and fulfillment services. Store terms are stated only from tool results in the conversation, which retires the pasted FAQ.

For personalization, the agent remembers what a customer asks it to remember and applies it in later sessions. A shopper who says "remember that I wear a 32 inseam" has that applied on a future visit.